When Zoom Meeting SDK authentication fails on Windows, the C++ listener template in the Zoom plugin (from Anthropic's knowledge-work-plugins repository) gives a specific message for three causes. An empty SDK Key or Secret corresponds to `AUTHRET_KEYORSECRETEMPTY`, an invalid JWT token to `AUTHRET_JWTTOKENWRONG`, and a timeout to `AUTHRET_OVERTIME`. A failure code outside those three is written to `std::cerr` as a generic failure along with its value. All of this happens in `AuthServiceEventListener::onAuthenticationReturn(AuthResult ret)`, whose fallback branch reads:

```cpp
    default:
        std::cerr << "Authentication failed: " << ret << std::endl;
```